**Velocity for Shopify plugin: how can I search commissions?**

There are three ways, according to the plugin's Claude marketplace listing: by rep, by order or by date range. Searching by rep finds the commissions for a particular sales rep, searching by order finds those tied to a particular order, and searching by date range finds those in a chosen period. The commissions come from Velocity, which the listing describes as a Shopify app for B2B brands that sell through sales reps and which calculates commission on every order.